A mobile developer at a furniture retailer has been asked to put the company's Zoom support assistant inside its Android app, and she wants Claude to have guidance specific to that job. The partner-built Zoom plugin, kept in Anthropic's knowledge-work-plugins GitHub repository, contains a skill for it named `virtual-agent/android`. The skill covers Zoom Virtual Agent integration on Android through a WebView, the Android component that shows web content inside an app.

The skill's description lists four uses: Java/Kotlin bridge callbacks, native URL handling, `support_handoff` relay, and lifecycle-safe embedding. Her project touches each of them, since the app has to receive calls from the web page, decide what happens to links, relay handoffs, and embed the view safely. The skill file sits at `partner-built/zoom-plugin/skills/virtual-agent/android/SKILL.md`, and it points to Zoom's official documentation at https://developers.zoom.us/docs/virtual-agent/android/.